nCino Mortgage Admin MCP, a Claude marketplace plugin for nCino Mortgage administrators, lists a set of tools whose names all begin with the prefix `ncino_mortgage_`. Its loan officer tools include the six below, whose names pair the loan officer with the verbs create, get, change, demote, disable and enable:

```
ncino_mortgage_create_loan_officer
ncino_mortgage_get_loan_officer
ncino_mortgage_change_loan_officer_org
ncino_mortgage_demote_loan_officer
ncino_mortgage_disable_loan_officer
ncino_mortgage_enable_loan_officer
```